# Code Review: Summing Daily Skill Metrics into a Monthly Report

The Python function below totals a month of rows for one skill. Each row came from a single-day call to the Claude API's Get Skill Usage endpoint, `GET /v1/organizations/analytics/skills` (Claude Enterprise plan, `read:analytics` key scope).

```python
def monthly(daily_rows):
    return {
        "users": sum(r["distinct_user_count"] for r in daily_rows),
        "enabled": sum(r["enable_count"] for r in daily_rows),
        "sessions": sum(
            r["claude_code_metrics"]["distinct_session_skill_used_count"]
            for r in daily_rows
        ),
    }
```

**`users`: incorrect.** A person who uses the skill on several days is counted once per day. Rollup mode, which `starting_date` enables, recomputes `distinct_user_count` as an exact distinct count across the window (`ending_date` is exclusive):

```
GET /v1/organizations/analytics/skills?starting_date=2026-07-01&ending_date=2026-08-01
```

**`enabled`: remove.** `enable_count` is an org-wide, claude.ai-only count of distinct accounts that enabled the skill on one day, analogous to plugin `install_count`. Adding days double-counts members who enable it more than once, which is why rollup mode returns null. It is also null without enable reporting, or when `group_by[]` or `filter[]` scopes to `user_id`, `rbac_group_id` or `product`; `sum` fails on those nulls.

**`sessions`: read it from the rollup.** The Claude Code session count, like `cowork_metrics.distinct_session_skill_used_count` for Cowork and `chat_metrics.distinct_conversation_skill_used_count` for claude.ai conversations, is approximate over a range, with typical error below 2%. Handle null, which appears on aggregated rows where a distinct count cannot be computed.

**If money is added later:** `estimated_overage_spend` and `attributed_list_price` are addable across days, and rollup mode already returns the window's sum. With `group_by[]=user_id`, each row's `estimated_overage_spend` belongs to that user. Grouped or filtered amounts may total less than the ungrouped value, since spend on a member–skill pair with no counted usage that day is dropped from those cuts.